**Tool names for creating, deleting and aggregating Softr data**

To add records, Claude has `create_record` and `create_records`; to remove them, it has `delete_record` and `delete_records`. For structure, the pairs are `create_database` and `delete_database`, `create_table` and `delete_table`, and `create_field` and `delete_field`. Aggregation is covered by `aggregate_data`. All eleven names appear in the tool list of the Softr connector, which links Claude to the app builder Softr.